Serving an older tagged plugin release to people whose Claude Code version the newest release doesn't support depends on an unpinned source. This fallback is available in Claude Code v2.1.323 or later. With a relative-path source, part of the job falls to users: they add the marketplace's git repository without appending a ref like `#stable`. On the author's side, the source in the marketplace entry leaves out two fields, `ref` and `sha`.